`ClaudeOrganizationSettingsUpdated` is an activity returned by the Claude Compliance API's activity feed, `GET /v1/compliance/activities`. It carries an array called `updates`, and every entry in that array describes one organization setting that changed. The entry's `type` names the setting, `current_value` holds the value immediately after the change, and `previous_value` holds the value immediately before it. Both value fields are optional and can be null. An entry for the chat setting looks like this:

```json
{
  "type": "chat_enabled",
  "current_value": true,
  "previous_value": false
}
```